Two admins at a shipping port operator offboard crane planners in opposite ways. One only disables the person in the company's identity provider, the system behind single sign-on. The other only deletes them from Claude Enterprise (claude.ai). The developer writing a shared runbook finds that each method leaves something behind.

In an organization that requires single sign-on, disabling the identity provider account stops new sign-ins, yet the person still appears in `GET /v1/organizations/users`, the Admin API's member list. Removing the member with `DELETE /v1/organizations/users/{user_id}` takes them off that list, but while their identity provider account stays active, automatic provisioning can add them back the next time they sign in.

A runbook that should both block access and clear the list therefore includes both steps. Where the identity provider manages membership (SCIM), the removal itself can be done only in the identity provider.